Wen is designing a database table for a conference organizer's Zoom sessions and has to decide which columns to create. He would like to know what information a meeting lookup hands back.

A useful starting point is the sample `getMeetingDetails` function in the meeting-details-with-events guide of the partner-built Zoom plugin for Claude (anthropics/knowledge-work-plugins repository). After calling the Zoom meetings endpoint, it returns thirteen fields from the response:

```javascript
return {
  id: meeting.id,
  uuid: meeting.uuid,
  topic: meeting.topic,
  type: meeting.type,
  status: meeting.status,
  start_time: meeting.start_time,
  duration: meeting.duration,
  timezone: meeting.timezone,
  host_id: meeting.host_id,
  host_email: meeting.host_email,
  join_url: meeting.join_url,
  password: meeting.password,
  settings: meeting.settings
};
```

These cover the identifiers, the schedule, the host, the link and password for joining, and the meeting's settings. The guide's usage example prints three of them: `topic`, `join_url` and `host_email`.